**Which model Claude Code's Explore subagent uses**

Explore, Claude Code's built-in subagent for codebase search, uses the parent conversation's model. When the parent runs Fable, the model depends on how you connect:

- With a Claude subscription, an Anthropic Console account, or an LLM gateway reached through `ANTHROPIC_BASE_URL`, Explore runs on the Opus model that the `opus` alias resolves to.
- On Amazon Bedrock, Google Cloud's Agent Platform, Microsoft Foundry, Claude Platform on AWS, or a Claude apps gateway, Explore stays on Fable.